**Claude Design work and the August 14, 2026 cutoff**

Two designers at the same studio compare notes. Ingrid moved her personal Claude account into the studio's organization in early August 2026, and her design systems never arrived. Sam is about to move and wonders whether his will be lost too.

The date explains Ingrid's result. Claude Design systems and projects move in migrations from a personal account to a Team or Enterprise organization made since August 14, 2026. In migrations before that date, they didn't move.

Sam's outcome depends on the organization's Claude Design setting. If Claude Design is turned off for the organization, his systems and projects don't move. If it simply isn't turned on yet, they move and appear once it is. He should find out which case applies before clicking "Move now," because the move can't be reversed.